**`ema_setup_endpoint`**

`ema_setup_endpoint` is the extra field that a connector's token endpoint returns during express admin setup for Enterprise Managed Auth, the auto-connect feature of Claude Team and Enterprise plans. After an administrator approves the consent screen, Claude exchanges the authorization code at the token endpoint. The field tells Claude where to send the trusted issuer URL next:

```json
{
  "access_token": "setup-access-token",
  "token_type": "Bearer",
  "expires_in": 300,
  "scope": "ema_issuer:manage",
  "ema_setup_endpoint": "https://auth.example.com/ema/trusted-issuer"
}
```

The URL uses `https` and shares an origin with the issuer, token endpoint, or MCP server. The response contains no refresh token.